A farm-management startup reads harvest notes into JSON with Claude through Amazon Bedrock. A new investor's cloud credits may push the team toward Google Cloud or Microsoft, and the lead developer worries about falling back to prompt-only JSON and a repair script.

No fallback is needed on availability grounds. Structured outputs, the feature that makes Claude's replies follow a JSON schema, are stable on all seven listed platforms:

- Claude API
- Amazon Bedrock
- Amazon Bedrock (bedrock-runtime)
- Claude Platform on AWS
- Claude Models on Google Cloud (Anthropic managed)
- Claude Models on Google Cloud (Google managed)
- Microsoft Foundry

None of these carries the feature as a beta. The choice of model still matters during a move: it must be one that supports structured outputs, and some schema rules and limits differ on Claude 5.5 and earlier models.